**Q: Anyone in our Linear workspace can write whatever they like in an issue, which makes me a bit nervous about wiring an agent to it. Does the Claude quickstart for Linear cover what a mention could get the agent to do?**

It does, in the project's `skill.md` file. The Linear × Claude Managed Agents quickstart in anthropics/claude-quickstarts has a section there titled "Issue text is untrusted input", which covers what a mention can make the agent do. The project's README points readers to it under the heading "Before you expose it". Beyond that topic, `skill.md` holds the mental model, gotchas, setup checklist and debugging notes. It is also the file Claude reads when you run `claude "walk me through setting this up"`.